**Q: Never built a verification loop in Claude Code. Where do I start?**

A verification loop is a cycle in which Claude checks its own work and fixes what fails. Delba de Oliveira's July 22, 2026 article gives six steps for creating one:

1. Pick the manual follow-up you did most often this week.
2. Try the built-in `/verify` skill first and see if it helps.
3. Write the procedure in plain English, as you'd hand it to a new teammate on day one.
4. Hand it to skill-creator, a plugin that interviews you, or drop the markdown file in `.claude/skills/` yourself.
5. Invoke it on a new task, confirm the check runs as part of the output, and iterate if needed.
6. Experiment with skill chaining, where one skill calls another, for an end-to-end verification flow.